**Effort levels on Claude Opus 5.6 and Claude Opus 5.5**

Effort has the same five levels on Claude Opus 5.6 and Claude Opus 5.5, and `medium` is the default on both. A given level doesn't mean the same amount of thinking on each model, however. This difference can affect an application even though the API returns no error. When moving to Claude Opus 5.6, start at `medium` and test several levels on your own tasks.